Leila, a clinical researcher, attached a single-cell dataset and typed only "analyze this." She has a specific cell type in mind, yet nothing in her message told Claude so.

An effective genomic analysis prompt for Claude does three things: it describes the attached dataset, names the focus, and asks for specific outputs. Claude Academy's example prompt shows the pattern. It explains that the attached single-cell dataset describes gene expression differences between adult and pediatric liver samples. It narrows the focus to parenchymal cells. It then asks Claude to go through the differentially expressed genes, create a heatmap, and identify pathways or sets of genes enriched in each sample.

Leila can rewrite her message the same way, with one sentence on what her file contains, one on the cells and comparison she cares about, and one listing the outputs she wants.